# Worked example: a scoped Atlassian token in Claude Tag

Priya administers Claude Tag for a company on Atlassian Cloud that requires API tokens with scopes. She therefore connects through the Atlassian gateway, `api.atlassian.com`, and leaves the **Jira & Confluence** entry alone. She builds the connector inside a new bundle, which applies nowhere until she adds places to it, so the token stays unused by any channel while she works.

**Creating the bundle.** At **Organization settings > Claude Tag > Bundles** she clicks **Add**, types `Atlassian gateway` as the name, and clicks **Create**. On the bundle's page, under **What's in it**, she clicks **Add**, selects **Connector**, and then selects **Custom connector**.

**Finding the cloud ID.** The cloud ID in a gateway request's path decides which Atlassian site the request reaches. Priya looks hers up at `https://<your-site>.atlassian.net/_edge/tenant_info`.

**Filling in the form.** After entering a **Name**, she supplies these values:

```text
Credential type:  Basic
Username:         claude@yourcompany.example.com
Password:         the API token
Allowed websites: api.atlassian.com
Path prefixes:    /ex/jira/<cloud-id>/
                  /ex/confluence/<cloud-id>/
```

The username is the email of the Atlassian account dedicated to Claude. Both prefixes carry the same cloud ID, written in lowercase. The form labels **Path prefixes** optional, but a connector on this host can't be saved without prefixes for one site. She clicks **Connect**.

**Choosing places.** Under **Where it applies**, Priya clicks **Add place**, picks her engineering channel under **Where**, and clicks **Add**. A workspace would also have been a valid choice. She finishes with **Save changes**, which saves the places.